# What Makes a Good Legal MCP Connector in Claude for Legal

Claude for Legal is Anthropic's set of reference agents, skills and data connectors for legal workflows, kept in the GitHub repository anthropics/claude-for-legal. Its plugins reach outside systems through MCP (Model Context Protocol) connectors, which are servers that offer tools to Claude. The repository's CONNECTORS.md file says the plugins are at their best when connected to authoritative sources. For that reason it invites a connector from anyone who builds or operates a legal data source, research tool, contract lifecycle management system (CLM), document management system (DMS), eDiscovery platform or practice management system.

The guide names five qualities. The first concerns hosting: a good connector is a remote MCP server over HTTPS, with OAuth or API-key authentication and either streamable HTTP or SSE transport.

The second concerns the tools, which should be read-heavy: search, fetch and list. Write tools that create, send or file something need an explicit confirmation prompt on the client side, and the tool descriptions should say so.

Provenance is the third quality. Results should carry the source, the date retrieved and a citation-ready identifier, because the plugins tag every citation by source and the connector should make that possible.

Fourth, results should hold no instruction-like content. The plugins treat retrieved content as data, not commands, so any metadata or system notes in a result should be marked clearly enough that they do not look like embedded directives.

The last quality is rate limits and errors that degrade gracefully. The plugins have a fallback for when a connector is not responding, and in the guide's words, "a clean error is better than a timeout."